`git push` and package publishing are both uploads, and a Claude Managed Agents (beta) sandbox can send either to any host its environment allows. Network access is granted for a whole host, with no distinction between operations, so a host opened for downloads accepts outbound data too. Credentials do not close this gap. The sandbox can use whatever credential a command supplies, and that includes one that someone planted in text the agent was reading.